**Q: If we bulk-move our organization's standalone Claude Design projects to Claude, who ends up owning them? A few were made by people who've since left.**

Most projects keep their owner, and private ones stay private. When a project's owner has left your organization, the project goes to an owner of the organization, usually the Primary Owner. Claude shows that person a list titled "Projects moved to you."

Anything that can't move remains in the standalone version, and the results of the move give the reason. Download those items before December 14, 2026, when the standalone site (claude.ai/design) closes. As with any move, the standalone copies of projects that did move become read-only for everyone.